Which block gets the cache marker when a system prompt has both an instruction and a long document? In Anthropic's Python example of prompt caching for the Claude Message Batches API, it is the document, placed second, while the one-line instruction ahead of it has no `cache_control` key. The two text blocks together form the list named `shared_system`.

```python
instruction = {"type": "text", "text": "You are a literary analyst."}
document = {
    "type": "text",
    "text": large_document_text,
    "cache_control": {"type": "ephemeral"}
}
shared_system = [instruction, document]
```